**Q&A: What the NVIDIA BioNeMo Agent Toolkit skills cover**

*I run a small computational biology group and we do a fair bit of docking and genomics alongside structure prediction. My understanding is that the NVIDIA BioNeMo Agent Toolkit in Claude's plugin marketplace goes beyond structure prediction and includes those other two areas as well. Have I got that right?*

Yes, docking and genomics are both named. The marketplace listing for the NVIDIA BioNeMo Agent Toolkit, made by NVIDIA BioNeMo, says its 40 skills for biomolecular research cover these areas:

- structure prediction
- docking
- genomics
- model fine-tuning and inference
- simulation
- workflow validation

All three kinds of work you mention appear on that list. The plugin's skills also extend to fine-tuning models and running inference, to simulation, and to validating workflows.